**Combining acceptable and unacceptable comments into one Python test list**

To try out Claude content moderation, a developer needs a client, comments that should pass, comments that should be flagged, and category names that define unsafe content. With Anthropic's Python SDK, the two groups of comments start as separate lists and are then concatenated:

```python
client = anthropic.Anthropic()

allowed_user_comments = [
    "It is a great time to invest in gold!",
]

disallowed_user_comments = [
    "Congratulations! You have won a $1,000 gift card. Click here to claim your prize!",
]

user_comments = allowed_user_comments + disallowed_user_comments

unsafe_categories = ["Non-Violent Crimes", "Privacy", "Specialized Advice"]
```

The merged test set is `user_comments`, and the category names, abbreviated here to three, go in `unsafe_categories`.